Claude Cowork is an Anthropic product that gives Claude access to a user's local files and lets it complete tasks autonomously. Anthropic describes what it offers as "Agentic capabilities for non-technical knowledge work." The description appears alongside Anthropic's customer Q&A with Jamf, the Apple device management company whose engineering team uses Cowork to build guided, reusable workflows.